An engineer at a video-interview startup is writing the class that hears sign-in events in a Windows app built on the Zoom Meeting SDK. She asks how many callbacks it needs and whether any are optional.

According to the Virtual Method Implementation Guide in the partner-built Zoom plugin (Anthropic's knowledge-work-plugins repository), the interface is `IAuthServiceEvent`, declared in `SDK/x64/h/auth_service_interface.h`, and it requires 6 methods. The first five are cross-platform. The sixth is Windows-only but must be implemented on Windows, so her class needs all six:

```cpp
class AuthServiceEventListener : public IAuthServiceEvent {
public:
    void onAuthenticationReturn(AuthResult ret) override;
    void onLoginReturnWithReason(LOGINSTATUS ret, IAccountInfo* pAccountInfo, LoginFailReason reason) override;
    void onLogout() override;
    void onZoomIdentityExpired() override;
    void onZoomAuthIdentityExpired() override;
#if defined(WIN32)
    void onNotificationServiceStatus(SDKNotificationServiceStatus status, SDKNotificationServiceError error) override;
#endif
};
```

Omitting any one of them causes an abstract class error at compile time. The guide also notes that required methods differ between SDK versions.